After a confusing week in which three groups edited the same agent, Fatima, an engineering manager at a grocery delivery service, wants the responsibilities written down. She would prefer not to draft the document from nothing.

Anthropic's single-agent-loop-kit includes a template for this. Step 5, Upkeep, under "Settle who owns what", says to copy this file into the repo and adapt it:

```
templates/CONTRIBUTING-skills.md
```

Its short version gives the system prompt, the shared end-to-end eval and review of anything new to one small central team, and gives each domain team its own skills and tools. Fatima copies the file into her agent's repository and adjusts it to her groups. The resulting ownership file is also one of the items brought to the step's closing check-in.